An IT administrator at an asset manager is rolling out the Claude add-in for Microsoft Office. Analysts and sales staff should each get different tools when they open it, and she wants working code to start from.

Anthropic's `anthropics/financial-services` GitHub repository has a Python reference for this in `claude-for-msft-365-install/examples/python-bootstrap`. It is a minimal FastAPI implementation of the Claude in Office `/bootstrap` endpoint, which an organization hosts and points the add-in at for per-user configuration.

The server does two things. It first validates the caller's Entra ID token, the Microsoft-issued token that identifies the employee. It then returns `skills` and `mcp_servers` for that employee, chosen from a simple RBAC (role-based access control) table in which the first matching rule applies. Her analysts and salespeople can therefore receive different lists from the same endpoint.